To learn that someone has disabled your customer-managed encryption key (CMEK) or removed Anthropic's access to it, a Claude API organization can receive an event, followed by a second one once the key is working again. Delivery doesn't cover every situation, as there are cases in which no event is sent. The feature that carries these encryption key events is organization webhooks, which is in beta.